**Limiting Claude Code search results by host**

A web search in Claude Code can be narrowed to certain hosts, or it can leave certain hosts out, but one call can't do both. To include only chosen hosts, Claude passes `allowed_domains` to the WebSearch tool. To exclude hosts, it passes `blocked_domains` instead. These two lists are mutually exclusive within the same WebSearch call.